# Recipe: supporting new test files and docstrings with Claude's text editor tool

Test creation and documentation generation are two uses of Claude's text editor tool. Both add content, and the `create` and `insert` commands cover them. In the Python SDK the tool definition needs just a `type` and a `name`:

```python
client = anthropic.Anthropic()

response = client.messages.create(
    model="claude-opus-5-6",
    max_tokens=1024,
    tools=[{"type": "text_editor_20250728", "name": "str_replace_based_edit_tool"}],
    messages=[
        {"role": "user", "content": "Write unit tests and a module docstring for primes.py."}
    ],
)
```

The tool runs in your environment, so your application must be ready to apply both commands.

**A new file.** A `create` input has three fields: `command` set to `create`, the `path` at which to make the file, and `file_text`, the content to write.

```json
{
  "command": "create",
  "path": "test_primes.py",
  "file_text": "import unittest\nimport primes\n"
}
```

**New text in an existing file.** An `insert` input has four fields: `command` set to `insert`, the `path` to modify, `insert_line` and `insert_text`. The text goes after the numbered line, so `"insert_line": 15` places it between lines 15 and 16. Zero means the beginning of the file, as with this docstring:

```json
{
  "command": "insert",
  "path": "primes.py",
  "insert_line": 0,
  "insert_text": "\"\"\"Module for working with prime numbers.\"\"\"\n"
}
```

**Preparing for accurate inserts.** When your application answers the tool's `view` command, which reads a file, it can prepend a number to each line (`1: def is_prime(n):`). The numbers are optional, yet Claude depends on them to place content precisely with `insert_line` and to request particular sections through the `view_range` parameter of `view`.